On the night of a charity auction, the organizers want their catalog-writing assistant to adopt a breezier voice for one batch of lots. The PHP developer's usual trick is to edit the shared configuration, run the batch, and set a phone alarm to change it back.

Claude Managed Agents makes the alarm unnecessary. Normally `model`, `system` and `tools` are defined on the agent, the persistent object that every session (a single run) refers to. A session can replace those values when it is created with `$client->beta->sessions->create`, by passing the `agent_with_overrides` form of the `agent` argument in place of the plain `agent: $agent->id`.

The auction batch would use that form to supply a different `system` prompt. The override holds for that session only, so other sessions keep the agent's own settings. An existing agent is still required, because the override form does not remove that first step.